**A missing app install blocks Claude Tag's guest check**

Suppose a Slack channel spans two workspaces in an Enterprise Grid, and only one of them has the Claude app installed. With the guest setting at **Restrict**, Claude Tag can't check that channel's members for guests, so it won't respond there. Its reply names the cause, saying the channel "is shared with a workspace Claude hasn't been added to". The person who can fix this is a Slack org admin, who adds the Claude app to the missing workspace. All workspaces that share the channel need the app before Claude can run its membership check.